**The `ce-plugins-2026-09-01` beta header**

The header `anthropic-beta: ce-plugins-2026-09-01` is accepted by the Plugins API's Set Plugin Installation Setting endpoint, but it is not required. A request that leaves it out must send the `anthropic-version` header, for example `anthropic-version: 2026-10-21`. The endpoint writes an organization-owned Plugin's installation setting and is available to Claude Enterprise organizations only, not to Claude Console organizations or those with HIPAA readiness enabled.